A community librarian had been asking Claude for small reading quizzes and puzzles for her after-school group. They ended up scattered across many chats, and each one did a single fixed thing. She wanted one place to see them, and she wanted the children to be able to interact with something smarter.

Anthropic addressed both needs on June 25, 2025. It introduced a dedicated space in the Claude app for viewing artifacts, which are the apps, tools and games that Claude creates when a user describes an idea. The same announcement added the ability to embed AI capabilities directly into artifacts, in beta, which turns them into interactive, AI-powered apps. The librarian opens the space from the sidebar of the Claude app, and to build an AI-powered reading tool she describes it to Claude in conversation, with no coding.